A developer at an architecture firm has finished a service that screens employees' prompts to Claude. When she tries to connect it in claude.ai, she finds that her role doesn't let her configure the connection.

The feature she needs is Inference hooks, which send governed prompts to an organization's AI security server (an HTTPS service run by the organization or its security vendor) for an allow or deny verdict before inference. Two conditions control access. First, Inference hooks are available only to Claude Enterprise organizations. Second, configuring them requires the `organization:manage` permission in claude.ai, and only the Owner and Primary owner roles hold it.

She should confirm that the firm is a Claude Enterprise organization, then ask an Owner or the Primary owner to do the configuration. Her server code remains her job, while the hook setup belongs to someone with `organization:manage`.